Checking a workspace's rate-limit overrides from a terminal on Google Cloud (Anthropic managed) takes two shell variables, `ANTHROPIC_GOOGLE_CLOUD_PROJECT` and `WORKSPACE_ID`, plus the `gcloud` command to print an access token:

```bash
curl https://claude.googleapis.com/v1/projects/$ANTHROPIC_GOOGLE_CLOUD_PROJECT/locations/global/claudeOrganization/invoke/v1/organizations/workspaces/$WORKSPACE_ID/rate_limits \
    -H 'anthropic-version: 2026-10-21' \
    -H "Authorization: Bearer $(gcloud auth application-default print-access-token)"
```

Both variables go into the URL, while the token goes into the `Authorization` header. The operation behind this command is the Claude API's List Workspace Rate Limits endpoint.